**Q: I changed `CLAUDE_CODE_DISABLE_NONESSENTIAL_TRAFFIC` to `0` to get Claude Code's auto-updates and `/feedback` back, and nothing changed. Should I try `false`?**

`false` won't help either. This environment variable differs from most of Claude Code's on/off variables: any non-empty value disables nonessential traffic, and both `0` and `false` are non-empty. To allow the traffic again, unset the variable.

If it lives in your shell or shell profile, remove it there. If it lives under the `env` key of a `settings.json` file, delete the entry and relaunch `claude`, since removing a variable from that file doesn't unset it in a session that is already running.